After a team reshuffle, a generalist analyst inherits a bank, an oil producer and a media company, and she asks whether each industry has its own yardstick. According to the valuation reference of the initiating-coverage skill, found in the equity-research plugin of Anthropic's anthropics/financial-services repository, each of these does. When it explains how to select the appropriate multiple in trading comparables, it lists three sector-specific ones. Banks take P/B, which is Price/Book. Oil and gas companies take EV/Production, which sets enterprise value (EV) against production. Media companies take EV/Subscriber, which sets enterprise value against subscribers. These sit beside the general choices that the reference also names: EV/Revenue, EV/EBITDA and P/E.